**Choosing the AWS account that will carry EFS customer traffic on Amazon Bedrock**

One AWS account holds all the end customer projects of an Enterprise Frontier Safeguards (EFS) platform, a company serving Claude to its own customers through Bedrock. In that account, each end customer who uses EFS has their own Bedrock project, linked to their own user profile in the platform's Anthropic organization. EFS is on per project and off for the account, and that design decides which accounts are suitable.

| Candidate account | Verdict |
| --- | --- |
| Has EFS for the company's own traffic | Don't use it. Setup turns EFS off for the account. |
| Has zero data retention | Don't use it. Turning off EFS and Enterprise Data Controls could end zero data retention. |
| Meant for customers' traffic, with neither of the above | Suitable. |

Membership in an AWS Organization raises one more point. An account can inherit EFS and Enterprise Data Controls when its Organization enrolls, so the platform opts out explicitly:

```bash
aws bedrock put-trusted-access-program-account-enrollment \
  --program-identifier anthropic-efs \
  --opt-in disabled \
  --region us-east-1
```

The same command is repeated with `anthropic-edc` for Enterprise Data Controls.

The opt-outs come after approval, which shows as the status `eligible` from `aws bedrock get-trusted-access-program --program-identifier anthropic-efs-platform --region us-east-1`. They come before enrollment, which is `aws bedrock put-trusted-access-program-account-enrollment --program-identifier anthropic-efs-platform --opt-in enabled --region us-east-1`.

Whoever does the setup also needs AWS CLI 2.42.0 or later and an AWS role whose permissions include both `sts:GetWebIdentityToken` and `sts:TagGetWebIdentityToken`.